Creating a `uprof_` profile doesn't yet clear an end customer for traffic. The customer may still be awaiting a decision (`pending`, so look again later) or may have been refused (`rejected`, so EFS is unavailable to them). Only `active` allows a platform to start sending Enterprise Frontier Safeguards (EFS, in beta) requests on Claude Models on Google Cloud (Google managed). These values appear in `programs.efs.status` (C# and Go: `Programs.Efs.Status`), read in Python like this:

```python
profile_id = "uprof_011CZkZCu8hGbp5mYRQgUmz9"

client = anthropic.Anthropic()
profile = client.user_profiles.retrieve(profile_id)
print(profile.programs)
```